The pactflow skill is part of the Swagger Contract Testing plugin in the Claude marketplace, where it is described as an expert assistant for PactFlow and Pact contract testing. It is meant to be used whenever the user mentions related topics. Those topics include PactFlow, Pact, contract testing, consumer-driven contracts, provider verification and can-i-deploy.